A university lecturer has two semesters of recorded Zoom classes and would like fresh transcripts of them for a course archive. According to the `scribe` skill in the partner-built Zoom plugin for Claude, recordings that Zoom manages can be re-transcribed with Zoom AI Services Scribe once they have been exported to your own storage. The export comes first: Scribe works on uploaded or stored media, and the scenario is stated with that condition. For stored Zoom recordings, the skill does not work alone. Its chaining rule combines the plugin's `rest-api` skill (at `../rest-api/SKILL.md`) with `scribe`. With a set this large, the skill's core workflow points toward batch mode, which it recommends for stored archives and large sets, submitted with `POST /aiservices/scribe/jobs`.